Four keys appear together in one nested object when the Claude API returns its example federation rule, the authorization rule that binds an external OIDC identity to Anthropic. They are `audience`, `claims`, `condition` and `subject_prefix`. Three of them hold plain strings in the example, while `claims` is a map of string values such as `{"foo": "string"}`. In the example response of the beta Get Federation Rule endpoint, the object containing these keys is named `match`.